Reasoning, judgment and language make up most of the work in Caylent's migration pipelines, according to its team, and Claude takes on all tasks of that kind. Precision tasks are left to deterministic scripts, while edge cases and final output are validated by Caylent engineers. This deliberate division of labor is how the AWS consultancy organized Caylent Accelerate, its agentic delivery system.